A team that wants to study its brand's AI visibility, meaning how the brand appears across AI answer engines, can do so from inside Claude, using metrics, sources, competitor benchmarks and content workflows. The Claude marketplace listing that offers this is the AthenaHQ plugin. It is for authorized users, who can also manage their AthenaHQ workspace through it.